**Q: Which fields on a Claude Code OpenTelemetry event tell me who did something? Is an email address always there?**

Identity lives in the standard attributes that accompany each event. Two of them are `user.id` and `session.id`, which is per session.

The email address is conditional. These four attributes are included when the user is signed in with a Claude account or, in a cloud session, when the session's own credentials carry them:

* `user.email`
* `user.account_uuid`
* `user.account_id`
* `organization.id`

Queries shouldn't assume those four are present on every event. Be careful with `user.id` as a fallback too: it is scoped to the installation, except in sessions signed in to a Claude apps gateway through `/login`.